**Q: Claude Office add-in is listed under "My Add-ins" but there's no ribbon button. Cause?**

The manifest may not list that Office app as a host. The add-in's manifest XML names the Office apps it applies to in `<Hosts>`, and there are two such lists: one at the top level and one under `<VersionOverrides>`. For this symptom, the debug command in Anthropic's claude-for-msft-365-install plugin says to check both lists for the app where the button is missing, rather than stopping after the top-level one.